Duration settings on a self-hosted Claude Managed Agents server take a number with a unit, as in `30s`, `5m`, or `1h`. Integer settings take plain digits, with no sign, leading zero, or underscore. List settings vary with where they are set: a YAML list in the settings file, and a comma-separated string in an environment variable. This example has one duration and one integer:

```yaml
server:
  shutdown_delay: 30s
  max_connections: 1000
```